Kenji handles tooling questions for a game studio. In one week, three people bring him three Claude Code messages: `You've hit your weekly limit`, `Request rejected (429)` and `This request exceeds your group's budget`. They look unrelated, and he expects to research each one separately.

All three are usage limit errors in the Claude Code error reference. The category includes:

- `You've hit your session limit`, `You've hit your weekly limit`, `You've hit your Opus limit`, `You've hit your Sonnet limit`
- `Usage credits required for 1M context`
- `Server is temporarily limiting requests`
- `Request rejected (429)`
- `Credit balance is too low`
- Spend-limit messages such as `You've hit your monthly spend limit` and `This request exceeds your group's budget`

Kenji goes to Usage limits for each. `Server is temporarily limiting requests` is listed there too, despite the word "server".